**Identifying the remote MCP server behind a connection event**

Knowing that a user connected to or disconnected from a remote MCP (Model Context Protocol) server leaves open which server it was. The Compliance API activity feed, GET `/v1/compliance/activities`, answers this in two ways on its `integration_user_connected` and `integration_user_disconnected` activities. The display name is in `mcp_server_name`, and the server's ID is in `mcp_server_id`. Neither is required and either can be null; they describe the integration only when it is a remote MCP server.